**Timeline of the retired Claude 4 models**

*Doing a postmortem on batch scripts that died at different points in 2026. When exactly did the early Opus 4 and Sonnet 4 IDs stop working?*

On Anthropic-operated platforms, including the Claude API, the dates were:

| Model | Deprecated | Retired |
| --- | --- | --- |
| `claude-opus-4-20250514` | April 14, 2026 | June 15, 2026 |
| `claude-sonnet-4-20250514` | April 14, 2026 | June 15, 2026 |
| `claude-opus-4-1-20250805` | June 5, 2026 | August 5, 2026 |
| `claude-sonnet-4-5-20250929` | September 30, 2026 | November 30, 2026 |

Requests to a retired model fail, and on the Claude API the Messages API returns a 404 `not_found_error`. Partner-operated platforms run separate schedules: Claude Sonnet 4.5, for example, is available as a deprecated model on Amazon Bedrock (`bedrock-runtime`).